**Worksheet: choosing time limits before shipping a Ruby client for Claude**

Fill in one answer per row before configuring the Anthropic Ruby SDK (the `anthropic` gem, for Ruby 3.2.0 or higher). All values are in seconds.

| Question | Option | Default | Where it can be set |
|---|---|---|---|
| How long may a request take? | `timeout` | 10 minutes for non-streaming requests | client or `request_options` |
| How long may a started stream go without data? | `stream_idle_timeout` | 5 minutes | client or `request_options` |

**Row one, for the whole client.** A value given to the constructor becomes the default for all of that client's requests:

```ruby
anthropic = Anthropic::Client.new(timeout: 20)
```

**Row one, for a single call.** When one call needs its own deadline, the value goes under `request_options`:

```ruby
anthropic.messages.create(
  max_tokens: 1024,
  messages: [{role: "user", content: "Hello, Claude"}],
  model: :"claude-opus-5-6",
  request_options: {timeout: 5}
)
```

A request that runs out of time raises `Anthropic::Errors::APITimeoutError`. Timed-out requests are retried by default, up to two times, so allow for more than one attempt when estimating the wait.

**Row two.** Write a number to replace the 5-minute silence limit, or write `nil` to have no such limit.

**Cross-check the rows.** A stream answers to both options. `stream_idle_timeout` measures time without data, while a `timeout` that you set, on the client or per request, cuts off a stream that lasts longer than its value. With the 20-second client above, a stream is ended after 20 seconds even if text is still arriving, and `stream_idle_timeout: nil` does not change that.